Admin API keys and tokens and the Usage and Cost Analytics API share one trait: each applies to either kind of Claude organization. The first is the credential a program uses to manage an organization, and the second reports token usage and cost. Both serve Claude Console organizations, which are for building with the Claude API, and Claude Enterprise organizations, which are for using apps such as claude.ai. The keys themselves come in two forms, the Console Admin API key and the Enterprise Admin API key.